**Q: I added a small `sandbox` block to one group's policy in the Claude apps gateway, expecting it to merge with the org default the way `env` does. Is that how it works?**

`sandbox` doesn't follow the `env` rule. In the `managed` block of `gateway.yaml`, `env` shallow-merges with the `match: {}` catch-all, overriding the keys you set and inheriting the rest. A `sandbox` block set in any policy other than `match: {}` replaces the catch-all's `sandbox` block instead, so that group keeps only what you wrote in its own block.

To change part of the sandbox configuration for a group, copy the rest of the catch-all's `sandbox` block into the group's policy along with your change. A policy that sets no `sandbox` block inherits the catch-all's.